**Q: A colleague told me the Claude API beta lumps external key problems and Google Cloud project problems under one generic error code. True?**

No, the Claude API's Beta reference defines four separate error details objects for these cases, two per topic.

The external key codes are `external_key_not_found` and `external_key_provider_mismatch`. The first means that the organization has no active External Key with the given ID. The second means that the External Key is held by a key management service that the endpoint does not take.

The Google Cloud (GCP) project codes are `gcp_project_controlled_by_another_organization` and `gcp_project_not_verified`. The latter means that the organization has not proved that it owns the Google Cloud project that holds the key or bucket.